Core Technology/Products, in the report template of the initiating-coverage skill (Anthropic's anthropics/financial-services repository), contains a technology overview, a product portfolio and a product roadmap. Within the portfolio, each major product gets five fields: Description, Target Customers, Pricing Model, Competitive Positioning and Traction. Pricing Model includes typical contract values, and Traction means customers, revenue and growth metrics.